The Helm chart for a museum audio-guide script generator is nearly finished, but its author doesn't know what the app container needs in order to authenticate without an API key. The pod gets its identity from Idira Secure Workload Access (SWA), and spiffe-helper writes a JWT-SVID, a short-lived token carrying the workload's SPIFFE ID, to a file.

Workload Identity Federation exchanges that token for an Anthropic access token. The Anthropic SDK finds the rule and the file through five environment variables set on the workload:

| Variable | Value |
| --- | --- |
| `ANTHROPIC_FEDERATION_RULE_ID` | the federation rule's ID |
| `ANTHROPIC_ORGANIZATION_ID` | the organization's ID |
| `ANTHROPIC_SERVICE_ACCOUNT_ID` | the Anthropic service account's ID |
| `ANTHROPIC_WORKSPACE_ID` | the workspace's ID |
| `ANTHROPIC_IDENTITY_TOKEN_FILE` | `/run/swa-agent/anthropic/token` |

The service account here is the Anthropic one. Any process that can read the token file can call the Claude API as this workload, so only the workload should have read access.